# How to Manage a Monitoring Group with the Zoom Phone API

The Monitoring Groups tag of the Zoom Phone API has nine operations, as listed in the Zoom plugin of Anthropic's knowledge-work-plugins repository. The steps below walk through them from creation to deletion, giving the operation ID for each call.

**1. See what exists.** Send GET `/phone/monitoring_groups` to list the monitoring groups on an account (`listMonitoringGroup`).

**2. Create a group.** Send POST to the same path, `/phone/monitoring_groups` (`createMonitoringGroup`).

**3. Read or change the group.** One group is addressed as `/phone/monitoring_groups/{monitoringGroupId}`. Use GET to fetch it by ID (`getMonitoringGroupById`) and PATCH to update it (`updateMonitoringGroup`).

**4. Work with its members.** Membership lives on the `monitor_members` subpath. POST adds members (`addMembers`), and GET returns the members of the group (`listMembers`).

```
POST /phone/monitoring_groups/{monitoringGroupId}/monitor_members
GET  /phone/monitoring_groups/{monitoringGroupId}/monitor_members
```

**5. Take members out.** Two DELETE calls exist, and their reach differs. To drop one member, put that member's extension ID at the end of the path (`removeMember`). Leaving the ID off calls `removeMembers`, which removes all monitors or monitored members from the group.

```
DELETE /phone/monitoring_groups/{monitoringGroupId}/monitor_members/{memberExtensionId}
DELETE /phone/monitoring_groups/{monitoringGroupId}/monitor_members
```

**6. Delete the group.** Send DELETE `/phone/monitoring_groups/{monitoringGroupId}` (`deleteMonitoringGroup`).

Scope names are defined per operation, so check the Zoom API Hub page of each operation for its exact scopes before implementing these calls.